**`soft_deny` and `hard_deny` in Claude Code user settings**

`soft_deny` and `hard_deny` are rule lists for auto mode in Claude Code. Release 2.1.359, dated January 5, 2027, changed how they work when they are written in user settings: the entries began adding to the built-in rules instead of replacing them. To replace the built-in rules, the lists have to be supplied through `--settings` or through managed settings.